Members can end up needing a token or key that never renews when an admin enables add-in sign-in over a setup where Microsoft Entra ID or a bootstrap endpoint supplies gateway or Foundry credentials, since signing in to the organization ends their use of it. Configuring Microsoft sign-in (connection through the Office work account) first is the recommended order. When that isn't possible, or people work in Excel, PowerPoint, or Word on the web, the current arrangement should stay and sign-in for Claude for Microsoft 365 should remain off in the Enterprise Admin Console.